Having spent a week refining a summarization prompt, Elena expects to write another set of instructions telling the system which old database query results to throw away. She searches for the place to put that text and finds none.

Tool-result clearing in the Claude API has no prompt to tune, unlike compaction and the memory tool. The `clear_tool_uses_20250919` edit (beta `context-management-2025-06-27`) mechanically replaces old tool results with placeholders. Three of its settings are numeric and one is a list:

```python
{
    "type": "clear_tool_uses_20250919",
    "trigger": {"type": "input_tokens", "value": 30_000},
    "keep": {"type": "tool_uses", "value": 4},
    "clear_at_least": {"type": "input_tokens", "value": 10_000},
}
```

In this Python example, `trigger` is the context size that clearing waits for, `keep` is how many recent results survive, and `clear_at_least` is the minimum number of tokens removed per firing. The list-based setting, `exclude_tools`, exempts specific tools.